A corporate attorney preparing for an acquisition has a folder of very long agreements, far more text than an AI model can hold in view at once. GC AI, a Claude-powered legal platform, built infrastructure for this problem. Co-founder and CEO Cecilia Ziniti noted: "Many of our users are working with dozens of documents exceeding 100,000 tokens each, quickly filling available context windows." Tokens are the units of text a model processes, and the context window is how much it can take in at one time. GC AI's answer was a proprietary knowledge management system that makes the relevant documents, sections, and metadata available at the right time in each attorney's workflow and manages large document sets across matters.